**A background job completes during a pause: what gets sent?**

One message goes back, not two. Say the tests of the `web` package are running in the background and Claude's last Messages API response called only `wait`. As soon as the tests finish, the application builds a single message containing the answer to `wait` and the test outcome, known as a late result. Had the time limit expired first, the pause would have ended at that point too. These are the two ways in which a held wait call ends with Claude's async tools.